# How to Use Military and Veteran Family Assistant in Claude

Military and Veteran Family Assistant is a connector that military and veteran families can use through Claude. These steps describe what using it involves.

**1. Add the connector.** Its page in the Claude marketplace has an "Add to Claude" link, which opens in a new tab. The connector costs nothing, and it does not require a sign-in.

**2. Ask about a need it covers.** Suitable subjects include food, jobs and training, child care, kids' programs, and schools and special education, among others. A parent might ask about child care programs, and a veteran might ask about job training.

**3. Expect Claude to load the builders' notes first.** When a request calls for this kind of help, Claude begins by loading notes that were written by the team that built the connector.

**4. Ask what the notes say, if you want to know.** You can ask Claude about their contents.

**5. Follow up with the program yourself.** The connector shows you where to begin and how to get in touch with each program. Looking things up is the only thing it does, so the next step is yours. It is also not the VA or the military.

The connector's marketplace page lists three tools: `start_here`, `search_programs` and `get_program`.